**Q: I have the write block on in my Claude Code user settings. Could a repo I clone switch it off with `"blockWritesOutsideWorkingDirectories": false`?**

No. `permissions.blockWritesOutsideWorkingDirectories` is a Boolean accepted in any settings file, whether user, project, local, or managed, and a `true` in any file the session loads is enough to apply it. Writing `false` equals leaving it unset. A repository can enable the block for itself, but it can't override yours.

Lifting it means deleting the key from every settings file that sets it and then restarting Claude Code.

Cloud sessions are an exception: Claude Code might not apply the key there, since the file tools run inside a container that already acts as the boundary. The key needs v2.1.314 or later.